To make Claude Code react to something that happens outside the terminal, such as a CI failure or a chat message, the event has to be delivered into a session. Channels provide that delivery, carrying events from your own servers or from chat apps like Discord and Telegram. The receiving session is a CLI session on your own machine.